**Q: I saw "two hours down to five minutes" quoted for Artemis. That two hours is the average across all its customers, right?**

No, the two-hour figure describes a single customer. Anthropic's case study on Artemis, the cybersecurity startup built on Claude, says one enterprise customer's security team averaged two hours per investigation before adopting Artemis. With Artemis, the same cases produced structured, evidence-cited reports and response actions in less than five minutes. The case study separately reports a 96% reduction in mean time to resolution among the results Artemis delivers with Claude.